A platform engineer reuses a startup script from an older corporate proxy, with a login embedded in the address and an authorization flag on the command line. Her Claude Code runner, which runs the sessions, exits at start with an error about its Agent Proxy URL.

The URL for the self-hosted Agent Proxy comes from the `spawn-runner` hook or the runner's image, so that is where she fixes it. It must start with `https://` and omit any user name or password. She also removes these flags, which can't be combined with an Agent Proxy URL:

```
--proxy-authorization-command
--proxy-authorization-file
```

Finally, she confirms that the runner meets the Agent Proxy's runner requirements.